**Design note: who does what in a Claude Agent SDK deployment**

The Claude Cookbook notebook "Hosting your agent", published May 22, 2026, takes one Python research agent built with the Claude Agent SDK and deploys it on Docker, then Modal, then Kubernetes. Three things stay identical throughout: the agent code, the container image and the HTTP interface. Only the operational machinery around the container varies.

**Request path.** A caller sends its request to a gateway. The gateway handles authentication, which keeps that responsibility out of the agent. The request then goes to an agent container, either newly spawned or already owning the session (one conversation). The container calls the Anthropic API and persists its sessions to `/data`.

**Required jobs.** Any deployment must spawn a container when work comes in, route each request to the container owning its session, manage lifecycle by killing idle containers and restarting crashed ones, and persist transcripts so that conversations outlive restarts.

**Ownership by tier.**

| Job | Tier 1: Docker | Tier 2: Modal | Tier 3: Kubernetes |
|---|---|---|---|
| Spawn | By hand | Modal | Delegated |
| Route | By hand | Not delegated to Modal | Delegated |
| Lifecycle | By hand | Modal | Delegated |
| Persist | By hand | Not delegated to Modal | Delegated |

At tier 3, "delegated" means handled by Kubernetes together with a small gateway.

**Consequence.** No row of the table touches the agent container itself. After an agent has been containerized behind a stable interface, picking a host is a deployment decision and calls for no rewrite. A move between tiers reassigns the four jobs and leaves the image as it was.